`409` from the Admin API `desktop_config` endpoint means that the `expected_version` in a write is not the current version of the Claude Desktop configuration. `expected_version` holds the `version` integer you read earlier, and `version` increases with every change. To recover, read the configuration again and reapply your change to the fresh copy. This command builds the write body from a newly saved read:

```bash
jq -e 'select(.version != null) | {config, status, group_settings, expected_version: .version}' \
  desktop-config.json > update.json
```